# Code review: "We enabled the beta, so refusals are retried now"

A pull request added the `server-side-fallback-2026-07-01` beta to a service that calls the Claude API. Its request body, trimmed to the relevant field, was unchanged:

```json
{ "model": "claude-sonnet-5-5" }
```

**Comment 1: this request never falls back.** Server-side fallback is the beta feature in which the API takes a refused request, tries it on another model, and returns one response. It operates only when the body contains `fallbacks`. The smallest fix is this:

```json
{ "model": "claude-sonnet-5-5", "fallbacks": "default" }
```

**Comment 2: the description overstates the trigger.** It says that "failed calls" are retried. The retry happens only when a safety classifier refuses, so please reword it.

**Comment 3: test the three kinds of problem.**

- *No fallback happened.* With `"default"`, the refusal stands if its category has no recommended model or is excluded from server-side fallback. It also stands if the only candidate is a model that we can't access, which is dropped with no error.
- *An unexpected model answered.* Anthropic sets default routing for each model and can change it, so tests shouldn't hard-code the responder. A list of one to three permitted fallback models lets us name the candidates.
- *The `fallbacks` field returned an error.* `"default"` gets a 400 error under `server-side-fallback-2026-06-01`. A list entry gets one for any key other than `model`, `max_tokens`, `thinking`, `output_config`, and `speed`.

**Comment 4: cost logging assumes one model per call.** A single request can now contain several attempts, each one a run on a different model. The response reports how each attempt is billed, so the logger should record that instead of charging everything to `claude-sonnet-5-5`.